An on-demand `compaction` block (Claude API beta `compact-2026-09-04`) summarizes only the messages that were in the compaction request. Turns taken after that request was sent are outside the summary and follow the block unchanged. Compaction in the background builds on this behavior. If the summarized history ended on a `user` turn and the reply arrived while the API was writing the summary, the next request has two `assistant` messages in a row: the block, then the reply. That is fine, because the block still comes first.